The value `2026-10-21` appears as a version string in the example call that looks up a user's membership in a Workspace through the Claude API. It travels in a request header, written in curl as `-H 'anthropic-version: 2026-10-21'`. That header is named `anthropic-version`, and the Get Workspace Member endpoint (`GET /v1/organizations/workspaces/{workspace_id}/members/{user_id}`) lists it as an optional string.